**Running the survey analysis every cycle**

Engagement surveys close on the same cadence each quarter, so the analysis can repeat on a timer. Claude Cowork can check every Monday at 9am for a new export in `People/engagement-<quarter>`. If one is there, it runs the Human Resources plugin's /org-planning skill on it and saves the People brief and action plan in that quarter's folder. The feature behind this is a scheduled task, which you get either from Scheduled in the sidebar or by describing it to Claude in a prompt.